**Q: I thought api.anthropic.com was just for chat-style calls to a model. A colleague says our agent workloads go through it too. Who's right?**

Your colleague is. The Claude API is a RESTful API served at `https://api.anthropic.com`, and it gives your own code access to two things: Claude models and Claude Managed Agents. Sending messages to Claude is one use. Running agent sessions inside managed cloud sandboxes is another, and both go to the same base address. Direct model calls use the Messages API at `POST /v1/messages`, while agent sessions are run through the Sessions API at `POST /v1/sessions`, which is in beta.